About 68% fewer legitimate emails were flagged as malicious, and malicious recall (the rate at which truly malicious emails are caught) did not dip. Accuracy also climbed from roughly 90% to 97%, as of December 2026, on a sealed holdout set, meaning test data kept out of all model tuning. Both results, as Anthropic's case study presents them, belong to the phishing defense company Doppel and its work with Claude.